**Q: Confession: I once mashed Enter in Claude Code's `/bug` command and fired off a report by accident, and GitHub popped open too. Can that still happen?**

Not from repeated Enters, provided you are on Claude Code 2.1.328 or later. That release, dated November 19, 2026, changed `/bug`, the command for sending a bug report, to ask Yes or No before sending.

With that question in the way, pressing Enter several times no longer sends a report, and it no longer opens GitHub either. If you still see the old behavior, run `claude --version` to check whether your installed version is older than 2.1.328.